**I want my friend to be able to DM my Claude Code Telegram bot. I just add her @username to the allow list in access.json, right?**

No, the Telegram plugin's list holds numeric Telegram user IDs, not usernames. The top-level `allowFrom` in `~/.claude/channels/telegram/access.json` is an array of the IDs permitted to DM the bot, each written as a string. Usernames are optional and can change, while numeric IDs are permanent. Your friend can get her ID by messaging @userinfobot.

```jsonc
{
  "dmPolicy": "pairing",
  "allowFrom": ["412587349"]
}
```

`dmPolicy` covers everyone else, setting how the plugin treats DMs from senders who are not in `allowFrom`. Under `"pairing"`, the default, an unknown sender receives a pairing code and the message is dropped. `allowlist` drops such messages silently. `disabled` drops everything, including allowlisted users and groups.